**Q: The Desktop usage page shows a recent settings download for everyone on my team. Can I take that as proof that our settings and hooks are in effect?**

No. In a Claude Desktop third-party (Desktop 3P) deployment, a recorded download on the **Desktop usage** page shows only that Claude Code outside Claude Desktop, in a terminal, an IDE, or a script, received your organization's settings. It doesn't show that the settings apply on the member's computer, and it doesn't show that a hook ran.

Read the **Claude Code in terminals and IDEs** column as confirmation of delivery, and check separately that your settings apply and your hooks run.